**Why a reopened Claude Code worktree stays at its old commit**

A git worktree reopened by name stays at its old tip unless Claude Code resets it to the default branch. Any one of these prevents the reset: a base other than the default `"fresh"`; a sandbox restricting the session's file writes or enabled in the worktree's or main checkout's `.claude` settings; uncommitted or untracked files (gitignored ones excepted); a branch other than Claude Code's own; or unmerged commits. Merged means the remote branch is gone and the non-merge commits are on the default branch. Claude Code also skips the reset in further cases, including unverifiable state and pull or merge request references passed to `--worktree`.